**Why would a user's plugins or skills be missing after the Claude Desktop move to the Enterprise Admin Console?**

Check two settings and your plugin sources. With automatic import on, Claude Desktop 5.11492.0 or later migrates plugins that users uploaded unless `userPluginUploadsEnabled` is `false`, and skills that users saved unless `skillCreationEnabled` is `false`.

Optional organization plugins that a user turned on migrate only if your organization offers them from one of these places:

* your plugins directory
* a marketplace that your inference gateway serves
* a marketplace at the same repository or URL as before

Configure these before users sign in, because changing them later doesn't migrate the skipped items. Marketplaces that users added themselves, and the plugins from them, are not migrated either.